# Test plan: a workspace router for end customer ZDR (Python)

Our router picks a Claude API workspace for each end customer (a company using our product) that applied to Anthropic for zero data retention (ZDR) on Covered Models. A request through the wrong workspace returns no error, so a call that succeeds can't prove the routing is right. We test the decision itself.

The function below is our own code. It takes a retrieved user profile as a plain dictionary.

```python
def pick_workspace(profile: dict, internal_use: bool) -> str:
    node = profile
    for key in ("programs", "efs", "features", "data_retention_exemption"):
        node = node.get(key) or {}
    if node.get("status") == "active" and internal_use:
        return "zdr"
    return "30-day"

APPROVED = {"programs": {"efs": {"features": {
    "data_retention_exemption": {"status": "active"}}}}}

assert pick_workspace(APPROVED, internal_use=True) == "zdr"
assert pick_workspace(APPROVED, internal_use=False) == "30-day"
assert pick_workspace({}, internal_use=True) == "30-day"
```

**Case 1** uses the shape of an approved end customer's profile, where the data retention exemption is a feature under the `efs` program. Internal use goes to the workspace with ZDR.

**Case 2** covers an approved end customer that serves Claude to its own customers. Only internal use gets ZDR, so these other requests stay in the workspace with 30-day retention.

**Case 3** has no status. An absent status is handled like any value other than `active`.

**What these tests can't catch.** The function is only as current as the profile passed in. Anthropic can withdraw an approval, and misrouted traffic still raises no error. A separate scheduled job must check each user profile's status, and its results must reach the router.